A real-estate listings company has three engineers already in its Anthropic organization who now need access to the workspace used for a new virtual-tour captioning project. A fourth engineer should lose access to it while staying in the organization.

Membership of a single workspace is its own Admin API resource on Claude Platform, at `/v1/organizations/workspaces/{id}/members`, separate from the organization-wide member list at `/v1/organizations/users`. The Python SDK, from the August 26, 2026 releases on, nests it as `client.beta.organization.workspaces.members`, with `add`, `list`, `update` and `remove`. The team lead calls `add` for the three engineers and `remove` for the fourth.

In the `ant` CLI, the nesting is written with colons: `ant beta:organization:workspaces:members add|list|update|remove`. On this list, `--limit` caps the results returned. An Admin API key (`sk-ant-admin...`) set in `ANTHROPIC_API_KEY` covers these calls.